**For years I've forced a tool call through `tool_choice` to get reliable inputs. Can I keep doing that on Claude Opus 5.5?**

Not on that model. Forced tool use means the `tool_choice` types `any` and `tool`, and Claude Opus 5.5 (`claude-opus-5-5`) answers both with a 400 error. Claude Fable 5.1 behaves the same way, so moving between those two models won't get around it.

The replacement is the `auto` type combined with strict tool use, the feature that guarantees tool inputs conform to the tool's schema. Before migrating to Claude Opus 5.5, search your code for every request that sets `tool_choice` to type `any` or `tool`, change it to `auto`, and apply strict tool use to the tools whose inputs must match their schemas.